Measured by how often tasks get completed successfully, the two main architectures for Claude applications are not equal. The workflow, a sequence of Claude calls defined in advance, has the higher rate. The lower rate goes to the pattern in which Claude decides for itself how to use a set of tools, which is the agent.